Omar's script approves harmless commands in Claude Code and then kicks off a logging job in the background. To his surprise, approved commands are being refused, with an error containing the phrases `stdio went quiet` and `refusing to honor the suspect capture`.

Those phrases point to one mistake. When a Claude Code hook script prints an allow and then starts a background process without redirecting that process's stdout and stderr, Claude Code blocks the tool call and reports that hook error.

The order in Omar's script is right, since the decision should be printed before any background process starts. What's missing is the redirect, which keeps the job from holding the hook's output open. If his job is `log-job.sh`, the last line becomes:

```bash
"$CLAUDE_PROJECT_DIR"/.claude/hooks/log-job.sh >/dev/null 2>&1 &
```